Kenji, who automates chores for a hospital's IT help desk, has the settings block of his Claude Code slash command finished but is unsure what to write in the body to tell Claude what to do.

The legacy example command in the example-plugin of anthropics/claude-plugins-official, `commands/example-command.md`, offers a three-step outline under its Instructions heading:

```
When this command is invoked:

1. Parse the arguments provided by the user
2. Perform the requested action using allowed tools
3. Report results back to the user
```

The arguments are whatever the user typed after the command name, and the allowed tools are those pre-approved in the frontmatter, which in that example are Read, Glob, Grep and Bash. Kenji can start from these steps and fill in the specific action his command should perform.